Bad parts have reached a customer, and the quality engineer writing up the problem has no way to tell from the plant's records whether any are already fitted into assemblies. She is tempted to leave that line out. The nonconformance report (NCR) contract in the claude-for-manufacturing plugin (repository anthropics/claude-plugins-official) shows the alternative in its sample NCR, which uses made-up data:

```yaml
- { location: installed_at_customer, qty: 0, uom: each, checked: false, action: "Ask Example Aerospace whether any of the 120 have been installed.", urgency: immediate, owner: null, customer: "Example Aerospace", source_ref: "not verifiable from our records" }
```

The pairing of `qty: 0` with `checked: false` records that nobody knows whether parts are installed. The contract keeps the entry because an omitted location reads as "no parts there" rather than "not checked." Her report should therefore include the location and mark it unverified.